# How to write a visual philosophy with the canvas-design skill

The canvas-design skill in Anthropic's anthropics/skills repository has Claude write a design philosophy, meaning an aesthetic movement described in words, before any artwork is made. These are the steps and guidelines it sets for that document.

1. **Name the movement.** The name is 1-2 words long. The skill's sample names are "Brutalist Joy", "Chromatic Silence" and "Metabolist Dreams".

2. **Articulate it in 4-6 paragraphs.** The paragraphs should be concise but complete.

3. **Show how the movement manifests visually.** The text should address five aspects:
   - space and form
   - color and material
   - scale and rhythm
   - composition and balance
   - visual hierarchy

4. **Mention each design aspect once.** Under the guideline "Avoid redundancy", Claude should not return to points about color theory, spatial relationships or typographic principles unless the return adds new depth.

5. **Stress craftsmanship several times.** This is a requirement of the skill. The philosophy must say more than once that the final work should look as though it took countless hours, was labored over with care, and comes from someone at the absolute top of their field. Suggested phrases are "meticulously crafted," "the product of deep expertise," "painstaking attention" and "master-level execution."

6. **Leave room for interpretation.** The guideline "Leave creative space" asks for a text that is specific about the aesthetic direction and still concise. The reader of the philosophy is what the skill calls "the next Claude", the stage that expresses the philosophy visually, and it needs space to make its own interpretive choices at a very high level of craftsmanship.